An online course builder streams quizzes as JSON from Claude Sonnet 5.6. The developer set the token limit just above a typical quiz's length and closes any connection that is silent for 20 seconds. Some quizzes are truncated and others get disconnected.

Both limits are too tight for structured outputs on the Claude API, the feature that holds a response to a JSON schema. Output that isn't returned can still count toward `max_tokens`, so allow about twice the expected output. For a quiz of roughly 2,000 tokens, that means a `max_tokens` near 4,000.

The idle timeout needs room too. Structured outputs stream in larger pieces, and during a long pause the stream's pings can be 30 seconds apart. A 20-second cutoff can drop a healthy stream, so the developer should set it comfortably above 30 seconds.